# Briefing: which Ruby version does what in anthropic-sdk-ruby

Several Ruby versions play a part in developing the Anthropic SDK for Ruby, and each has a distinct role.

**Local development.** The `.ruby-version` file in the repository specifies the version that a contributor installs, and that version is the oldest Ruby the library supports. The file should work with rbenv, or with asdf and its ruby plugin. Once that Ruby is in place, `./scripts/bootstrap` installs all the required dependencies.

**Local linting.** The lint script works on the version in `.ruby-version`. It runs both the linters and the type checkers, and it takes them from a separate bundle defined by `lint/Gemfile` and `lint/Gemfile.lock`. If that bundle's gems are missing, the script installs them.

```bash
$ ./scripts/lint
```

The library supports two separate type checkers: sorbet, which verifies `*.rbi` files, and steep, which verifies `*.rbs` files. A companion script draws on the same bundle to format the code and fix all lint issues automatically:

```bash
$ ./scripts/format
```

**Continuous integration.** GitHub CI splits its work across versions:

- Tests run on the newest Ruby 3.2 release.
- Linting runs on Ruby 3.4.
- Formatting is checked on Ruby 3.4.9.

The SDK's README lists Ruby 3.2.0+ as its requirement.